**brand-guidelines and internal-comms**

`brand-guidelines` and `internal-comms` are two example skills in Anthropic's skills repository (github.com/anthropics/skills). In that repository, `brand-guidelines` is one `SKILL.md` file with no scripts and no reference files, which makes it a good model for a skill made only of instructions, such as a style or formatting rule. `internal-comms` pairs its instructions with an `examples/` folder of sample documents, and its `SKILL.md` tells Claude to consult them.